Ninety-five percent is the goal on three separate questions about a Claude support chatbot. Did it hand the conversation to a human when that was needed, counting correct handoffs against missed ones? That is escalation accuracy, 95 percent or higher. Did its responses stay tied to the subject or to the customer's query? That is topic adherence, at 95 percent of responses. Did it correctly interpret intent, critical next steps and the shape of a successful resolution in sampled conversations? That is query comprehension accuracy, 95 percent or higher.